Keisha is pitching a new bike-rental service and wants to show investors what the operations screen will look like, but no rides have happened yet, so she has no figures to share. The `/build-dashboard` skill from the `data` plugin in Anthropic's anthropics/knowledge-work-plugins repository covers a request made with a description and no data. In that case the skill tells Claude to do three things. It creates a realistic sample dataset that matches the schema she described, meaning the fields her records will have. It notes in the dashboard that the numbers are sample data. It also provides instructions for swapping in real data later. Keisha describes her fields, such as station and ride date, after `/build-dashboard` and leaves out the optional data source argument.